More important issues flagged, far greater consistency in flagging them than any of the Opus models, and a lower time to first issue: Spellbook Senior Engineer Jordan Weir credited one model with all three when describing contract review at the legal AI company. He called its output "just generally a better result." Weir had high regard for Opus 4.6 as well, which he described as "absolutely groundbreaking," but the model that pulled further ahead in Spellbook's testing, per Anthropic's case study, was Claude Fable 5.